**Why a syntax score is either 10 or 0**

Only two syntax scores are possible in the code-based grading taught in the Claude Academy course "Claude with Google Cloud's Vertex AI". A 10 means the model's output, after `text.strip()`, parsed as its expected format. A 0 means the parse attempt failed with an error, so the syntax is invalid. These scores come from Python syntax validation functions named `validate_json`, `validate_python` and `validate_regex`. Here is the one for Python output:

```python
import ast

def validate_python(text):
    try:
        ast.parse(text.strip())
        return 10
    except SyntaxError:
        return 0
```